For adding a field, Claude has `create_company_field`, `create_deal_field` and `create_recording_field`. New views are handled by `create_company_view`, `create_contact_view`, `create_deal_view` and `create_recording_view`. A new contact calls for `create_contact`, and an admin automation for `create_admin_automation`. All nine of these creation tools are among those provided by Claap, the sales-context plugin listed in the Claude marketplace.